`get_current_datetime`, `add_duration_to_datetime` and `set_reminder`, the example tools in Claude Academy's lesson on Claude API agents, are used in different combinations depending on the request. For "What's the time?", Claude calls `get_current_datetime` alone. For "What day of the week is it in 11 days?", it calls `get_current_datetime` and then `add_duration_to_datetime`. For a gym reminder next Wednesday, it might use all three tools in sequence.